A 404 convinced a developer at a tool-rental company that the path for reading Claude's permitted networks was misspelled. It was correct, and the request was missing a header.

On the beta IP allowlist Admin API, `/v1/organizations/ip_allowlist` returns 404 in several cases: `anthropic-beta: admin-ip-allowlist-2026-10-22` is missing, the access token lacks the `org:admin` scope, or the credential doesn't match the organization type. Individual Claude Console accounts and organizations that can't use these endpoints get it too. If the header and a proper credential still fail, contact Anthropic support.

Other statuses point elsewhere. A 401 means the credential is missing, invalid, scoped to a workspace, or created for a parent organization and not in one of its organizations. A plain 403 means an Enterprise Admin API key lacks the scope, or the linked account's role can't manage the allowlist.